Giving a Claude Managed Agents agent the tools of Linear's MCP (Model Context Protocol) server takes two linked entries in the agent definition:

```json
{
  "mcp_servers": [
    { "type": "url", "name": "linear", "url": "https://mcp.linear.app/mcp" }
  ],
  "tools": [
    { "type": "mcp_toolset", "mcp_server_name": "linear" }
  ]
}
```

The string `linear` ties them together: it is the server's unique `name` and also the toolset's `mcp_server_name`. The endpoint address, reached over Streamable HTTP transport, goes in `url`, and `type` is `"url"`. All three server fields are required for each item in `mcp_servers`.